**I've rewritten my formatting rules for Claude three times: "be concise," "use clear sections," "keep it uniform." Is sharper wording the fix?**

Try showing the result instead of describing it. Among the prompting techniques for consistent Claude output is constraining with examples, which means the prompt contains a sample of the output you're after. Anthropic's guidance rates this as more effective than abstract instructions such as the three you quoted.

So in place of "use clear sections," paste a short specimen that has the sections, in the order and shape you want. One exception applies: if you need JSON that follows a schema, use Claude's structured outputs feature rather than prompting, unless you need more flexibility than a schema allows.